**Multi-tenant C# app on `AnthropicAwsClient`, one API key per tenant. Can I keep one client and override the key per tenant?**

Not through `WithOptions`. Build a new `AnthropicAwsClient` for each key, with `ApiKey` set in `AwsClientOptions`. The C# cloud platform clients (Bedrock, Bedrock Mantle, Foundry, Google Cloud, AWS and `AnthropicVertexClient`) determine how to authenticate at the moment you build them, and most use the `Authorization` header for it. The releases of those packages that depend on v13 of `Anthropic` therefore ignore an `ApiKey` or `AuthToken` set through `WithOptions`, and the copy keeps the credentials the original was built with. The replace-on-copy behavior you may know from `AnthropicClient` doesn't extend to them.